Running commentary and internal reasoning do not belong in a channel built for messages that the user has to see verbatim, and overusing the channel that way undoes the reason for having it. For Claude Fable 5 agents, this limit applies to the developer-defined `send_to_user` tool. One sentence in the system prompt states it: "Use send_to_user only for user-facing content, not for narration or reasoning."